# Comparison: Public and Private Company Historical Files

Step 1 of Task 2 in the initiating-coverage skill, from Anthropic's anthropics/financial-services repository, gives Claude separate instructions for public and private companies.

| | Public company | Private company |
|---|---|---|
| Raw material | The latest 10-K | Financial statements if available, press releases with revenue figures, funding announcements, industry estimates or comparable company data |
| File | `[Company]_Historical_Financials_[Date].xlsx` | A simplified historical file |
| Contents | All line items of the three statements for 3-5 years | Estimated revenue if available, estimated margins (from comparables if needed), key ratios and metrics |
| Documentation | A dedicated "Notes" sheet | A record of all assumptions and sources |

The public-company workbook has five sheets in a fixed order. "Historical Income Statement", "Historical Cash Flow" and "Historical Balance Sheet" hold the extracted lines, "Historical Metrics" holds calculations from them, and "Notes" comes fifth. That last sheet records the 10-K filing date and fiscal year end, any one-time items or adjustments, and differences between non-GAAP and GAAP figures. It also holds the segment breakdown when revenue is split by product or geography, along with data quality notes and limitations.

A private-company file relies more on estimates, and the skill requires every assumption and source behind them to be written down.

Step 1 ends with a five-item verification checklist. All three financial statements have been extracted for 3-5 years. Numbers reconcile across statements, with net income tying. Key metrics are calculated correctly. The Excel file is saved and can be opened. Data sources are documented, including 10-K dates and page numbers.